`POST /webhook` is the route in the Express.js quick-start handler of the Zoom plugin's `setup-zoom-webhooks` skill. It has two outcomes. If the request's signature does not match `v0=` plus the computed hash, the handler returns HTTP 401 with the text "Invalid signature". If it matches, the handler reads the `event` and `payload` fields from the JSON body, logs the event and responds with HTTP 200.

```javascript
if (signature !== `v0=${hash}`) {
  return res.status(401).send('Invalid signature');
}

// Handle event
const { event, payload } = req.body;
console.log(`Received: ${event}`);

res.status(200).send();
```